**Q: We route Claude Code through an LLM gateway using `ANTHROPIC_BASE_URL`. Which `allowedProviders` entry do we need? I assumed `"gateway"`.**

You need `"customEndpoint"`; `"gateway"` refers to a Cloud gateway sign-in. The `"customEndpoint"` value applies when the Anthropic API or a cloud provider's API is directed to a different host. That includes an LLM gateway set through `ANTHROPIC_BASE_URL` or through a provider's endpoint variable like `ANTHROPIC_BEDROCK_BASE_URL`.

Listing the value isn't enough. An administrator must also pin the variable by setting it in a managed `env` block, and Claude Code admits the session only when its value exactly equals the pinned one. `allowedProviders` is a managed setting for Claude Code v2.1.285 or later.